# Self-test: tool use with Claude from Java

Try each question about the Anthropic Java SDK before reading its answer.

**1. What does tool use let a model produce other than plain text?**
It lets the model emit instructions for calling a tool or function, together with the parameters for that call, when a call is appropriate. This is how external tools and functions become part of the model's responses.

**2. How does the model learn what a tool accepts?**
You define a JSON schema for each tool. The schemas are what the model uses to work out when to use a tool and how.

**3. What does "strict" mode do?**
It makes the JSON that the model outputs conform to the JSON schema you provided in the input parameters.

**4. What tool does the Java SDK derive from this class?**

```java
static class ConvertCurrency {
    public String fromCode;
    public String toCode;
}
```

The tool is named `convert_currency`, which is the class name converted to snake case. Its parameters are defined by the two fields, `fromCode` and `toCode`. The SDK can do this for an arbitrary Java class.

**5. Which declarations are valid for a tool class: (a) top-level, (b) `static` nested, (c) non-static inner?**
Only (a) and (b) are valid.

**6. Where does that restriction originate?**
It comes from Jackson Databind (`com.fasterxml.jackson.databind`). The SDK uses that library to deserialize tool inputs into instances of your class, and Jackson Databind has no way to instantiate a non-static inner class. Dropping `static` from `ConvertCurrency` while it sits inside another class would break the rule.